Two different 400 errors stall a museum audio-guide generator in one afternoon. The first appears when the developer creates an environment that preinstalls `pandas`. The second appears when she starts a session for an agent that connects to a collection-database MCP server.

Both trace to switches in `limited` networking for Claude Managed Agents (beta), and both default to `false`. An environment that specifies `packages` is rejected unless `allow_package_managers` is `true`, even when `allowed_hosts` lists the registry hosts. While `allow_mcp_servers` is `false`, session creation fails if the agent, or an agent it can delegate to, declares an MCP server whose host is missing from `allowed_hosts`. Listing that host or enabling the switch fixes it. This Python SDK call lists the host:

```python
environment = client.beta.environments.create(
    name="audio-guides",
    config={
        "type": "cloud",
        "packages": {"pip": ["pandas"]},
        "networking": {
            "type": "limited",
            "allowed_hosts": ["mcp.example.com"],
            "allow_package_managers": True,
        },
    },
)
```